**Setting a style and marking a project in Claude today**

Anyone looking for a star option on a Claude project should pin the project, since pinning replaced starring on the current project page. Likewise, a person who wants to do what a selected style once did should turn to Skills. They took over from a menu that has since been deprecated, the one labeled "Use style."